Cross-session messaging is the Claude Code feature that lets Claude deliver a text message from one of your sessions to another. It runs on macOS, Windows and Linux, and Linux inside WSL 2 is included. The minimum version differs by platform: Claude Code v2.1.224 or later on macOS, Linux and WSL 2, and Claude Code v2.1.234 or later on native Windows. Provider and configuration also affect availability and which sessions Claude can message.